Claude Code in VS Code received several updates in version 2.1.346. It added support for MCP servers that ask the user to open a link, such as a sign-in page. A turn that a window reload interrupts now goes on in the mode it was sent in, instead of in Manual. The usage bars were also changed to warn at the same percentages as claude.ai.